`--manifest` is a flag of `pulse_compute.py`, the engine of the morning-plant-pulse skill in Claude for Manufacturing. It is meant only for a plant whose export headers the engine does not recognise, and it names a JSON file such as `columns.json` with this shape:

```json
{"roles": {"<file>": "output"}, "columns": {"output": {"qty_good": "<header>"}}}
```

Any file the engine cannot place appears in `context.files_not_used` with the reason. A separate flag, `--diagnoses`, changes where breakdown-diagnosis records are found: they are YAML or JSON files, read from `exports/diagnoses/` unless that flag names another folder.